**My other MCP tunnel install looks connected. Can I just shut down the old one?**

Test it with a real tool call first. Before stopping a departing install of a Claude Enterprise MCP tunnel stack, confirm that a remaining install serves requests.

Have a member of your organization find the connector in their connector settings in claude.ai, click **Connect** to sign in, and ask Claude to use one of the connector's tools. Any connected tunnel client can receive a request, so repeat the call until the `mcp-proxy` log of a remaining install shows `request completed` with status `200` or `202`. Read that log using the remaining install's own cluster context, name, and directory.

The only reason to skip this test is that calls already fail on every install.